**Claude started a task on its own the first time I opened the app. What is it?**

*I just got Claude Desktop from my company. It asked what work I do, and then Claude began walking me through plugins. I never typed anything.*

That is the guided setup. Claude Desktop on third-party platforms (3P), version 20.3155.0 or later, asks a new user about their kind of work at first start. If you have a connector, a plugin, or a plugin marketplace from your organization's configuration, Claude can then start a guided setup as your first task. In it, Claude shows you the plugins and connectors that your organization set up. The guided setup sends requests to your organization's inference provider, as any other task does.